**No warehouse connected to our Slack channel, so no charts from Claude Tag, right?**

That's only partly true. Claude Tag, which is Claude in Slack, can make charts from Slack history alone, and those need no connection at all. A warehouse comes in when you want Claude to query your stored data. In the "Answer data questions" use case, meant for analysts and data-adjacent teams, Claude runs warehouse queries and returns charts, and that requires BigQuery, Snowflake or Redshift. A connection is a tool that an admin links for the channel, so if you need warehouse queries and none of the three is linked, ask an admin to add one.